A radio station's production assistant has accumulated 600 functions for playlists, ad slots, studio bookings and transmitter logs. A presenter who asks to move one jingle needs perhaps three of them, yet every request places all 600 definitions in front of the model.

Claude Platform's tool search tool, a stable feature on Claude 4.5 and later models, is built for catalogs of hundreds or thousands of tools. Claude searches four kinds of text in the catalog: tool names, descriptions, argument names and argument descriptions. Only the definitions it needs then enter the context window.

To switch it on, the developer adds this entry to the request's `tools` array and sets `defer_loading: true` on functions that should wait until discovered:

```json
{
  "type": "tool_search_tool_bm25_20251119",
  "name": "tool_search_tool_bm25"
}
```

All 600 definitions still travel in `tools`, and the search tool itself stays non-deferred.